A solar-panel installer's quoting tool, written in C#, calls Claude with `AnthropicAwsClient`. Each regional office has its own key, and the developer tried making per-office copies of one shared client with a different key. Requests keep going out under the original key.

Cloud platform clients keep the credentials they were built with. The Bedrock, Bedrock Mantle, Foundry, Google Cloud and AWS clients and `AnthropicVertexClient` determine how to authenticate at build time, and most of them use the `Authorization` header for it. The releases of these packages that depend on v13 of the `Anthropic` C# SDK (Claude API version `2026-10-21`) ignore an `ApiKey` or `AuthToken` set through `WithOptions`.

To use another key with `AnthropicAwsClient`, build a new client with `ApiKey` in `AwsClientOptions`, one for each office's key. This differs from the plain `AnthropicClient`, where a credential passed to `WithOptions` replaces the existing one.